**Four mistaken beliefs about measuring Claude API latency on an eval**

A measured latency search compares many speed-related changes, called levers, on an eval for a Claude API workload. These assumptions lead it astray.

**"Any slow workload deserves the full search."** It needs three things at once: an eval covering that workload, a real desire to weigh many changes against each other, and a measuring budget that is approved or nearly so. Lacking any one of them, the better route is to try a single change.

**"The current setup was timed once, so later passes can leave it out."** A pass runs a set of configurations (each a pairing of model, effort and thinking) over the same tasks, interleaved, and the baseline, meaning today's setup, is always one of them. A full pass uses the whole eval, minus any tasks that were set aside.

**"The cached availability table says the feature isn't offered here, so it's out."** A cached platform availability table is never enough on its own. A lever that is tested and disappoints gets judged by the eval, but a lever that is skipped never reaches the eval, so a wrong skip is never corrected. Before writing "not available", fetch the lever's own documentation page and confirm it there.

**"A bigger model obviously costs too much, so it can be ruled out on paper."** A larger Claude model, like a higher effort level, does count as a paid lever. Its cost per task, though, is unknown until it has actually run. It therefore takes part in the quick first pass of the model x effort x thinking sweep, and the cost measured in that pass decides whether it stays.